Event schema versioning is out of scope in SEP-3415, the Model Context Protocol (MCP) Events extension created 2026-10-05. Neither event types nor occurrences carry a `schemaVersion` field, and nothing is version-negotiated at subscribe time. The revision relies on additive schema evolution, plus server-initiated termination when an event type is removed or changes in a breaking way. An in-band fingerprint, such as a `payloadSchema` hash carried in `_meta` on the descriptor and echoed on each `EventOccurrence`, is only a possible additive follow-on, not part of the extension.